**Q: Our gateway routes to several Claude models across clouds. Must I strip the interleaved thinking beta for models where it does nothing, and where does it go on Bedrock?**

On five platforms you can leave it in. The Claude API, Amazon Bedrock (`bedrock-mantle`), Claude Platform on AWS, Claude Models on Google Cloud (Anthropic managed), and Claude Models on Google Cloud (Google managed) accept `interleaved-thinking-2025-05-14` on any model and ignore it where it has no effect, as on Claude Opus 4.6. The beta is what lets extended thinking (the fixed `budget_tokens` mode) think between tool calls. On Amazon Bedrock (`bedrock-runtime`), put it in the request body's `anthropic_beta` array, as in this JSON fragment:

```json
{
  "anthropic_beta": ["interleaved-thinking-2025-05-14"]
}
```